Developers who attach a customer-held bucket for Enterprise Frontier Safeguards (EFS) from Go or C# write the two storage fields with a leading capital letter: `SafeguardsStorage` and `TranscriptsStorage`. Java and PHP developers start with a lowercase letter and write `safeguardsStorage` and `transcriptsStorage`. Each spelling maps to one of the Admin API's underlying fields, `safeguards_storage` or `transcripts_storage`.